Users, user groups, contacts, channels and rule executions each show up in tool names available to Claude: `fireflies_get_user`, `fireflies_get_usergroups` and `fireflies_get_user_contacts`, then `fireflies_list_channels` and `fireflies_get_channel`, and `fireflies_get_rule_executions`. A single listed tool carries the `fred_` prefix, matching the name of the Fireflies AI assistant Fred, and it is `fred_session_create`. The marketplace listing that names these tools is the one for the Fireflies connector.